**Acting on each batch outcome as it arrives**

Handling successes, errors and expirations differently does not require holding a whole Claude Message Batch results file in memory. Python code can take the results one by one as the file streams in memory-efficient chunks, read the outcome from `result.result`, and note which request it belongs to through `result.custom_id`. The Anthropic SDK method that supplies this stream is `client.messages.batches.results`:

```python
import anthropic

client = anthropic.Anthropic()
ok, failed, timed_out = [], [], []

for result in client.messages.batches.results("msgbatch_01HkcTjaV5uDC8jWR4ZsDV8d"):
    outcome = result.result
    match outcome.type:
        case "succeeded":
            ok.append(result.custom_id)
        case "errored":
            failed.append(result.custom_id)
        case "expired":
            timed_out.append(result.custom_id)
```